When a traveller asks to find or book a place to stay, the component meant for that request is `iquota-hotels`. Working through the iQuota tools, it looks up live availability at independent hotels, apartments and villas and makes bookings directly with the property. Alongside it comes a connection to iquota.io, provided by a connector called Iquota Hotels. Both are included in iQuota Hotels, a plugin made by iQuota and listed in the Claude marketplace.